An extraction job sends two reusable prompts to `claude-haiku-5-5`, one of 450 tokens and one of 2,000 tokens. Only the longer prompt is big enough to be cached. The 450-token prompt falls under 512 tokens, which is the shortest length that Claude Haiku 5.5 accepts for prompt caching. That figure is called the minimum cacheable prompt length, and 512 is the value listed for Claude Haiku 5.5 specifically.